**Q: In my terminal, Claude Code auto mode treated three blocks as "in a row", but Claude read several files and ran an allowed command between them. Shouldn't that have broken the streak?**

Not in terminal sessions with the countdown. The countdown is the two-minute prompt reading `Claude Code will automatically block this request`, which can appear after auto mode's classifier model blocks three times in a row.

In those sessions, blocks count as consecutive even when Claude reads files in between or runs a command that your allow rules cover. Allow rules are permission rules that pre-approve specific tools or commands. A sequence of a block, a file read, a second block, an allowed command, and a third block therefore counts as three in a row.